`max_tokens: 0` on a Claude API request can serve as a prompt cache keep-alive, a request whose purpose is to hold the cache warm through a pause:

```json
{"max_tokens": 0}
```

For pauses well short of an hour, this can cost less than the 1-hour cache duration, which writes at 2x base input where the default writes at 1.25x. Cache-read rates differ by model, and the keep-alive's advantage is larger on models whose cache reads are cheapest.